**Add**, under **Claude's access** on a Claude Tag workspace or channel page, attaches a plugin or skill to that one place. Select **Plugin** or **Skill**, pick the item in the dialog, and click **Add**. The dialog lists what is already on the **Skills and plugins** tab. An Owner can also enter a name in the search box and look under **More from your organization's library**, as can a Claude Tag admin whose custom role sets **Libraries** to **Can view** or **Can manage**.